**Q: My logs show a Claude Messages API reply that ended with `stop_reason` set to `tool_use`, and the user never got an answer. Did something break?**

Nothing failed. That stop reason means Claude wants your application to run a client tool, which is a tool you defined in the request and execute yourself. The response carries one or more `tool_use` content blocks describing the calls:

```json
{
  "type": "tool_use",
  "id": "toolu_01A09q90qw90lq917835lq9",
  "name": "get_weather",
  "input": { "location": "San Francisco, CA" }
}
```

Here `name` tells you which tool is wanted, `input` is the object of arguments to pass to it, and `id` is a unique identifier for this particular block. Log all three. Then run the tool and send its result back in a new request so that the conversation continues.